`schema_enforcement_failed` is a value of the `stop_reason` field, which tells why generation ended in a Claude API Messages response. It means that the model's output never matched the schema the developer supplied. The handling has two parts: the application discards the output, and it runs no tools. In TypeScript SDK code, the condition to test is `response.stop_reason === "schema_enforcement_failed"`.